**Q: Setting up Microsoft Foundry for Claude Code. Where do the env vars go so I only define them once for VS Code and the terminal?**

Put them in the `env` block of `~/.claude/settings.json`. Variables saved there reach both the Claude Code extension for VS Code and the Claude Code CLI, the command-line version. `CLAUDE_CODE_USE_FOUNDRY` is one example, and the guide for your provider lists the variables to use. The same location applies to the other third-party providers, Amazon Bedrock and Google Cloud's Agent Platform. For the extension, also check the **Disable Login Prompt** setting (`claudeCode.disableLoginPrompt`) in VS Code's settings, which turns off the sign-in screen.